To get single sign-on working for a console trial on self-hosted Claude Managed Agents, you bring the Docker Compose stack up again with the mock sign-in provider. Use disposable data only, because the provider issues an administrator's token to whoever can reach it. In the shell reserved for `docker compose`, name the two Compose files through `COMPOSE_FILE` and rebuild:

```bash
export COMPOSE_FILE=docker-compose.yml:docker-compose.oidc.yml
docker compose up --build -d
```

A new shell does not inherit the setting. Repeat the `export` line there before running any `docker compose` command.